**Q: How do I make Claude Desktop get new versions later without turning off auto-update?**

Set the `releaseChannel` key to `staggered`. The key has two values:

- `stable` is the default, and devices on it take each release as it rolls out.
- `staggered` is the slower channel, and devices on it typically trail `stable` by 7-14 days.

Check how the app was installed before you rely on this. `releaseChannel` has no effect on Linux or on installs from the Microsoft Store, so setting `staggered` doesn't slow releases for those devices. Also account for the cost of the slower channel: features and fixes, including security fixes, reach `staggered` devices later.